**Comparing the Tool Groups in the Defense.com Threat Analysis Plugin**

The Claude marketplace listing for Defense.com Threat Analysis names sixteen tools, the individual operations that the plugin makes available to Claude. They can be sorted by purpose into four groups.

| Group | Count | Tools |
|---|---|---|
| Threat queries | 8 | `get_biggest_risks`, `get_new_threats`, `get_threat_to_remediate_first`, `search_threats_by_keyword`, `get_latest_detections`, `get_threats_by_assignee`, `get_threats_by_source`, `get_threat_details_with_context` |
| Workload | 1 | `get_workload_analysis` |
| Training sessions | 4 | `start_training_session`, `submit_training_answer`, `get_training_hint`, `get_training_session_status` |
| Other training and awareness | 3 | `generate_training_questions`, `get_training_for_threat`, `get_security_awareness_brief` |

Threat queries form the largest group, with half of all the tools. Their names cover biggest risks, new threats, the threat to remediate first, keyword search, latest detections, lookups by assignee and by source, and threat details with context.

The workload group has a single member, but it has a close neighbor among the threat queries. The plugin lets users view team workload and assignments from their Defense.com portal, and both `get_workload_analysis` and `get_threats_by_assignee` are named for that subject.

Training accounts for the remaining seven tools, in two kinds. The plugin includes interactive security training sessions, and the four session tools are named for starting a session, answering, getting hints and checking status. The other three are named for content instead: generated training questions, training for a threat and a security awareness brief.